The Skills Over MCP group of the Model Context Protocol (MCP) community began as an Interest Group. It was formed on 2026-02-01, the same date that its experimental repository was created. On 2026-04-16 it was converted from an Interest Group to a Working Group, the type under which it now maintains the official MCP Skills extension.